A researcher installed NVIDIA's agent sandbox tool a while ago for another project and hopes he can skip the install step this time.

Whether he can depends on the version. The OpenShell quickstart for Claude Managed Agents needs an OpenShell `0.1.x` release. If `openshell --version` already prints `0.1.x`, the install step can be skipped. A `0.0.x` release has a different CLI and will not work. In that case, or with no install at all, the command is:

```sh
curl -LsSf https://raw.githubusercontent.com/NVIDIA/OpenShell/v0.1.2/install.sh | OPENSHELL_VERSION=v0.1.2 sh
```

Afterward, `openshell --version` should print `openshell 0.1.2`. The installer adds a system package and starts a service, so the quickstart's `openshell-sandbox` skill tells Claude to ask the user before running it.